**Adjusting depth of thinking with a fixed budget**

Deeper or shallower thinking on a Claude API extended thinking request comes from the size of the budget. That explains why raising or lowering effort may produce no difference in the thinking. On Claude Opus 4.5, effort acts on the entire response and operates alongside the budget. The parameter to edit when the goal is depth of thinking is `budget_tokens`.